A crossword app's backend developer wrapped her deploy script in extra logging. Each time it changes which GitHub repositories Claude can work with from Slack, it appends a line to a text file that she has to maintain, rotate and remember to read.

Claude Tag already records such changes. The repositories belong to a Claude Tag Bundle, which can give Claude access to GitHub repositories wherever it is attached in Slack and has a write access list and a read-only list. A change to a Bundle's repositories records an event in the Claude Tag Activity Feed. To find out which event that is, she looks it up in the Claude Tag Activity Feed events reference.

Her script makes its updates through the Claude Tag API, which is in beta and available to Claude Enterprise organizations only.